Microsoft Foundry (hosted on Anthropic) is the exception among the four platforms that carry the Files API, the Claude feature for uploading a file once and reusing it by `file_id`. Foundry lists the Messages API as Available on all models and has no entry for Managed Agents. The Claude API, Claude Platform on AWS, and Claude Models on Google Cloud (Anthropic managed) each list both the Messages API and Managed Agents as Available.